**Overlay filesystem for agent writes**

An overlay filesystem lets a Claude Code or Agent SDK agent write without modifying the underlying files. Its changes are stored in a separate layer, which you can inspect and then apply or discard. Use it when you want to review the agent's changes before persisting them. It differs from a `tmpfs` mount, which is cleared when the container stops, and from a dedicated volume, which is meant for fully persistent output.